**Computing total input for a request**

Getting the full input size of a Claude Messages API request takes an addition across three numbers: tokens read from the cache, tokens spent creating a cache entry, and the plain input count.

```
total input = input_tokens + cache_creation_input_tokens + cache_read_input_tokens
```

For instance, values of 50, 200 and 1,000 give a total of 1,250 input tokens. When a per-TTL view of cached tokens is needed, `cache_creation` provides it. All four fields belong to the response's `usage` object.